**Q: Am I right that docstrings in the Anthropic SDK for Python are Markdown, not reStructuredText?**

That's right, and it applies to comments too. According to the SDK's CLAUDE.md guide, the point is to match the generated docstrings. Most of the SDK is generated from the OpenAPI spec, and those docstrings come from the Markdown descriptions in the spec.

The guide lists four conventions to follow:

- Identifiers and literals go in single backticks.
- Examples go in fenced code blocks.
- Links are written as `[text](url)`.
- Arguments go under an `Args:` heading.